**Plugins page: rollout and default state on Enterprise**

The Plugins page, where Claude Enterprise members find skills and connectors as plugins, is on by default. When Anthropic announced it for Enterprise plans on December 7, 2026, the page was rolling out in two places: the Claude web app and the Claude desktop app.